A developer-tools administrator wants to show a line-by-line diff each time the company's centrally set Claude Code configuration changes, but her script keeps printing null against null. Nothing is broken. In the Compliance API feed at `GET /v1/compliance/activities`, a `ClaudeOrganizationSettingsUpdated` activity reports this change with an `updates` entry of type `claude_code_managed_settings`. The entry says that the organization's Claude Code managed settings changed, yet it does not return their contents: `previous_value` and `current_value` are always null. Three other fields help when they are present. The string `settings_uuid` identifies the settings, while the numbers `previous_version` and `current_version` give the version before and after the change. Her report can state that the settings moved from version 7 to version 8, for example. All three fields are optional and nullable, so the report needs fallback wording for entries without them.